**Short, sequential tasks and the levers they don't need**

Picture an agent whose every task is a brief conversation made of a handful of consecutive lookups with small results. That was the workload in the Claude Cookbook's Claude API latency guide (November 2, 2026), and its shape eliminated three levers. Few calls and small outputs removed the case for programmatic tool calling. Lookups in a row, with no independent pieces to hand off, removed the case for subagents. A history that never reached a compaction threshold removed the case for background compaction. These verdicts apply to that example agent's task shape.